# Worked example: logging permission prompts by call and agent

A developer using the Python Agent SDK (`claude-agent-sdk`) wants a record of which agent asked for which tool. The starting point is the callback's type alias:

```python
CanUseTool = Callable[
    [str, dict[str, Any], ToolPermissionContext], Awaitable[PermissionResult]
]
```

The three arguments are `tool_name`, `input_data` and `context`, and the return value belongs to the union `PermissionResultAllow | PermissionResultDeny`.

`ToolPermissionContext` is a dataclass with ten fields: `signal`, `suggestions`, `tool_use_id`, `agent_id`, `blocked_path`, `decision_reason`, `title`, `display_name`, `description` and `auto_mode_unchecked`, the last defaulting to `False`. `signal` is a placeholder for future abort support. Two fields serve the log:

```python
async def can_use_tool(tool_name, input_data, context):
    who = context.agent_id or "main agent"
    print(context.tool_use_id, who, tool_name)
    if input("Allow? [y/n] ") == "y":
        return PermissionResultAllow()
    return PermissionResultDeny(message="Not approved")
```

`tool_use_id` needs no fallback, since it identifies the exact call being prompted for and is always populated when it reaches `can_use_tool`. `agent_id` does need one: it holds an ID for calls from a subagent and is `None` for the main agent.

After a run, the log is shorter than the list of tools that ran. The callback replaces the interactive prompt and fires only when evaluation resolves to a prompt. Calls cleared by `allowed_tools`, by a settings allow rule or by the permission mode (a file edit under `acceptEdits`, say) never reach it. To record those as well, the developer adds a `PreToolUse` hook, which runs for them too.